**Could I spread read traffic over several quotas by changing `organization_id` from one Plugins API request to the next?**

That won't work. In the Plugins API for Claude Enterprise, a read that passes `organization_id` is counted according to the key that sent it, whatever value the parameter holds. It goes against the rate limit of the organization in which the API key was created. A key with no organization of its own has its reads counted against the parent organization's limit.

One key reading with many `organization_id` values therefore draws on a single allowance of 300 read requests per minute, which is also shared with that organization's other keys. Pace the whole job to fit within it.